Priya writes integration code for a logistics company and has been sitting in on calls of a Model Context Protocol (MCP) working group for a few weeks. She would like to put a topic on the next agenda and wonders what standing that takes.

MCP working groups and interest groups recognize four participation levels. An Observer, which is where Priya stands, follows the work with read access, may attend meetings, and has limited discussion participation. A Participant is an active contributor who can propose agenda items and take part in async votes. A WG Member is a sustained contributor with demonstrated expertise and is counted for quorum, in working groups only. A Lead, called a Facilitator in an interest group, provides operational leadership: setting the agenda, facilitating and escalating.

Participant is the level Priya needs, and she gets listed as one by asking a Lead.